**Q: We already have plenty of automation scripts. How is an agent different?**

Anthropic draws this comparison in its article on the key benefits of agentic coding. Traditional development automation, it says, requires predetermined scripts in which every step is mapped in advance, and those scripts break when their assumptions change. Agentic systems, meaning AI agents such as Claude Code that execute tasks autonomously, are described as working differently. According to the article, they assess each task dynamically, choose appropriate tools based on context, evaluate the results, and adjust their strategy when an initial approach fails. Anthropic says this resilience lets developers tackle problems where the solution path isn't obvious.